# Code review: firing a Claude Code scheduled task from an alert handler

**Change under review.** An alert handler should start a Claude Code cloud scheduled task (formerly routine), a saved prompt that runs in the cloud. The feature is in research preview on Pro, Max, Ultra, Team and Enterprise plans, and its API surface may change. The ID and token below are placeholders.

```bash
curl -X POST https://api.anthropic.com/v1/claude_code/routines/trig_01ABCDEFGHJKLMNOPQRSTUVW/fire \
  -H "Authorization: Bearer sk-ant-oat01-xxxxx" \
  -H "anthropic-beta: experimental-cc-routine-2026-04-01" \
  -H "anthropic-version: 2023-06-01" \
  -H "Content-Type: application/json" \
  -d '{"text": "Sentry alert SEN-4521 fired in prod. Stack trace attached."}'
```

**Choice of trigger.** An API trigger is right here. It gives the task a dedicated HTTP endpoint for alerting systems, deploy pipelines, internal tools or anything that can make an authenticated request. Each POST with the bearer token starts a new session and returns its URL.

**Setup notes.** The README says to add the trigger with `/schedule`, which won't work. The CLI can add a GitHub trigger, but an API trigger and its token are handled only on the web. Please document these steps:

1. Open the task at claude.ai/code/routines and select **Edit** from the menu next to its name.
2. Click **+** in the **Trigger** row and select **API**.
3. Copy the **Fire URL**, then click **Generate token**.

The trigger is live as soon as the token is generated, so **Save changes** is unnecessary.

**Token handling.** The token appears once and can't be retrieved later. Copy it immediately and keep it in the alerting tool's secret store rather than in this script. With the placeholders left in, the request fails with `401`.

**Payload.** The `text` value arrives in a `<routine-fire-payload>` block labeled as untrusted data, so the saved prompt must refer to that block explicitly for Claude to act on it.